**Amounts, errors, and request IDs in the gateway admin API**

*I'm writing a client for the Claude apps gateway admin API. Can I set caps in euros, and what do errors look like?*

Euros won't work. The gateway mirrors the conventions of Anthropic's Admin API, so cap amounts are whole-number strings of USD cents: `"50000"` is $500. A `POST` with any other `currency` is rejected with `400`.

Errors use this envelope:

```text
{type: "error", error: {type, message}, request_id}
```

Admin responses carry a `request-id` header whether the call succeeds or fails, and error bodies repeat the value as `request_id`. The header name has a hyphen, while the body field has an underscore.